`/help` is a command in the Monta plugin for Claude, the Claude marketplace plugin that operates EV charging infrastructure through the Monta API. Running it shows what the Monta plugin can do. The capabilities are grouped by area, and the output includes example prompts. It is one of the plugin's six commands.